**Why a Claude Enterprise increase request is still pending after a limit was raised by API**

An admin may raise a member's limit through the Claude Enterprise Admin API and then find that the member's request for a higher limit is still in the pending queue. This happens when the new value was written directly with `POST /v1/organizations/spend_limits`, a call that leaves request status untouched. Raising the limit and resolving the request in one step is the job of `POST /v1/organizations/spend_limit_increase_requests/{id}/approve`. The Admin API is in public beta, and the organization needs an Enterprise plan and usage credits turned on.